**What does the Orion plugin in the Claude marketplace actually connect to?**

It links Claude to two Orion systems. One is Orion Connect, which is Orion's portfolio accounting solution. The other is Redtail, Orion's CRM (customer relationship management system). The plugin is listed in the Claude marketplace by Orion Advisor Solutions, and Orion's stated aim is that advisors can move from question to answer without leaving the conversation. In practice, portfolio data from Orion Connect and client relationship records from Redtail both become reachable from the same Claude chat, so an advisor can draw on the two together.